A travel-booking startup wants the safety data from its Claude workspace kept in its own AWS account, and the platform engineer is unsure how many pieces she has to build by hand. Customer-owned storage, part of the beta Enterprise Frontier Safeguards (EFS) on Claude Platform, keeps a workspace's Sealed Safety Data in a bucket that you own.

On Amazon S3, the setup needs three things in your AWS account: the bucket, a KMS key, and the IAM roles that give Anthropic access. If the team deploys with CloudFormation or Terraform, a single file creates all three, so the engineer has nothing to assemble separately. A team that provisions AWS resources with its own tooling has to create the bucket, the key and the roles individually.